**Q: A teammate told me that setting `speed` to fast is all it takes to get quicker output from any Claude model. Anything else I need to send?**

Possibly a header. In the `params` of a beta Message Batch request (`POST /v1/messages/batches`), the optional `speed` field sets the inference speed mode and accepts `"standard"` or `"fast"`. Choosing `"fast"` enables high output-tokens-per-second inference:

```json
{"speed": "fast"}
```

Some models require the `fast-mode-2026-02-01` beta header whenever `speed` is `"fast"`, so the body field alone isn't always enough. Check which models need it in Anthropic's fast mode guide before relying on the setting.